**Resolved recall and verbose canonical names**

Resolved recall, in the Claude Cookbook's knowledge graph evaluation, is entity recall against the hand-labeled gold set after entity resolution has replaced each name with its canonical form. It can fall below the raw figure. If the resolver chooses a verbose form such as "Neil Alden Armstrong" and the scorer's alias map does not cover it, a name that matched gold before resolution stops matching. That drop is a scoring artifact, not a resolver bug. The fix is to extend `alias_map.json` whenever a canonical form appears that the scorer does not recognize.